`ThinkingConfigDisabled`, the Java SDK's setting for turning thinking off, is rejected by Claude Opus 5.6, Claude Sonnet 5.6 and Claude Opus 5.5. The Claude API answers such a request with a 400, and lowering the effort does not help, since the rejection applies at every effort level. A thinking budget, which is a fixed token count written as `ThinkingConfigEnabled.builder().budgetTokens(N)`, fails with a 400 on these three models as well. Thinking is always on for them.